**A model pick that lasts for only one Claude Code session**

Choosing a model in Claude Code by typing `/model <name>`, or by pressing `Enter` in the `/model` picker, changes the running session's model and also stores the choice as your default in `~/.claude/settings.json`, the user settings file. The second part can fail while the first succeeds. You then work on the new model for now, but a fresh session goes back to the previous default. Claude Code flags this outcome with a notice containing `for this session only · couldn't save it as your default`, followed by the file path and the reason.